**`tool_use_id` and parallel programmatic tool calls**

`tool_use_id` is the field on a `tool_result` that names the call it answers. In the Claude Cookbook's tutorial on programmatic tool calling (PTC, where Claude's code calls tools from the code execution environment), the November 24, 2025 run on `claude-sonnet-4-6` delivered eight parallel `get_expenses` calls as ENG007, ENG005, ENG008, ENG006, ENG003, ENG004, ENG002, ENG001. The Python agent loop tags each result with the ID of its call and sends everything in a single user message:

```python
tool_results.append(
    {
        "type": "tool_result",
        "tool_use_id": tool_use_id,
        "content": content,
    }
)

messages.append({"role": "user", "content": tool_results})
```